**Skills from MCP servers show up in Claude Code on my personal Max account but not on my work Team account. Same server. Why?**

The default depends on the plan. When you sign in with `/login` on Pro, Max, or Ultra, MCP skills are on. With `/login` on Team or Enterprise, they stay off until your organization turns them on.

That default changes on January 21, 2027, when MCP skills turn on by default for Team and Enterprise members who sign in with `/login`. It remains off for organizations with a compliance setting such as HIPAA, zero data retention, or customer-managed encryption keys. On any plan, MCP skills need Claude Code v2.1.331 or later, and skills from claude.ai connectors need v2.1.347 or later.